Where does the one-off provisioning step live? A developer of a crossword-publishing tool expected a separate installer to download for her tunnel host and found none in the Compose steps.

In the Docker Compose deployment of MCP tunnels on Claude Platform (research preview), the programmatic access flow defines provisioning as a service named `setup`. It uses the same image as the proxy with a different entrypoint. This excerpt leaves out the environment and hardening keys:

```yaml
setup:
  image: us-docker.pkg.dev/anthropic-public-registry/images/mcp-proxy@sha256:d243d30642d39857a0579e465cb3b9bf3ae7c1141e83143bb6856777a31467a5
  entrypoint: ["/setup"]
  command:
    - init
    - --api-url=https://api.anthropic.com
    - --output=dir:/data
    - --token-version=1
  volumes:
    - ./data:/data
  profiles: ["setup"]
```

The service sits under the `setup` profile, and she invokes it by name with `docker compose run --rm setup` once her federation identifiers and identity token are exported. It then fetches the tunnel token, generates a CA and server certificate, and registers the CA with Anthropic. The manual flow has no `setup` service.